**Briefing: The Garvan Institute of Medical Research and Claude**

*The organization.* Anthropic's customer Q&A "How the Garvan Institute is changing the way it does science with Claude" describes the Garvan Institute of Medical Research as one of Australia's leading biomedical research institutes. It credits Garvan with deep expertise in three fields: genomics, immunology and cancer.

*The collaboration.* Anthropic announced a collaboration with Garvan in March 2026. Under it, Anthropic provided what the Q&A calls a significant investment in Claude credits, directed at supporting the institute's genomics research.

*The extent of adoption.* Use of Claude at Garvan went beyond the laboratories. The Q&A reports institute-wide adoption covering research, operations and administration. It also counts more than 20 software engineers and data scientists who were actively using agentic development tools.

*The researchers supported.* Anthropic's AI for Science program gave support to two of Garvan's senior researchers:

- Professor Joseph Powell of the Garvan Institute, whose work concerns how genetic differences between people cause disease.
- Professor Daniel MacArthur, who is jointly based at Garvan and the Murdoch Children's Research Institute and works on diagnosing rare genetic conditions.

Anthropic interviewed both professors for the Q&A, together with Garvan's Chief Scientific Officer, Professor Sarah Kummerfeld. The conversation covered upcoming research in drug discovery and rare disease diagnosis, as well as the effect that adopting Claude was having on how their teams approach science.